**Is an empty recommendations list ever acceptable at the end of a Claude API cost review? It feels like I skipped the work.**

Yes, and on a small bill it may well be the correct result. A cost review sizes each lever (a possible change such as prompt caching, batch processing or lower effort) by its savings ceiling, the most it could remove from the bill. Each lever then has to justify the paid API runs and the effort needed to validate it. When total spend is low, it can happen that none of them does. "Nothing here is worth changing" is a successful finding in that case and not a failed review. Report it plainly, together with the spending profile that supports it.